Whether to use the Oxford comma, whether text takes title case or sentence case, how numbers and dates are written, how headers, lists and emphasis are formatted, and whether an acronym is defined the first time it appears are all style guide matters. In Anthropic's Marketing plugin, the `brand-review` skill groups them under a dimension called Style Guide Compliance, which it evaluates once brand guidelines are configured.